A string that starts with `urn:ietf:params:oauth:request_uri:` and works for 600 seconds is what `auth.claude.com` hands back after a successful push of authorization values to `/v1/oauth/par` in the Sign in with Claude beta. You see both the string and its lifetime in the HTTP 201 response:

```json
{"request_uri": "urn:ietf:params:oauth:request_uri:EXAMPLE", "expires_in": 600}
```

The browser carries that string in place of the pushed values when you redirect it. Its field name is `request_uri`, and the field that reports its lifetime in seconds is `expires_in`.